A SPIFFE workload may request JWT-SVIDs, its signed identity tokens, for relying parties unrelated to Anthropic. A Workload Identity Federation rule for the Claude API will accept those tokens too unless it restricts whom they were issued for. Choose one value, such as `https://api.anthropic.com`, configure spiffe-helper or the Workload API call to request it, and always require that same value in the rule's `audience` matcher.